**Archived, yet not ready to continue**

Moving on right after archiving a compromised Claude Enterprise MCP tunnel can be premature. Ask two questions. Could a cluster or host be exposed, with the tunnel's page having shown a **Beta token** or "Use connect tokens for this tunnel"? There, for any tunnel to be checked that runs a release before 3.0.0, ask the Anthropic account team for the check and hold off on revoking certificates until then. Could an Owner's account be compromised too? Secure it first. A yes to either question calls for the check of each tunnel.